As a join key, `resource_details.id` connects an Access Transparency `anthropic_access` event (the record of an Anthropic employee viewing covered content) to one Claude Messages API request. Its value matches the `msg_...` message ID that the Messages API places in the `id` field of every response body:

```json
"resource_details": { "type": "message", "id": "msg_0ExampleExampleExample" }
```

The match is only possible when the application stored that `id` at request time. Storing it next to internal metadata, such as the application, end user, or conversation, makes the result of the join more informative.